An allow or deny answer from the organization's own server can stand between a user's prompt and Claude's response. Claude forwards each prompt to that server, holds off on generating, and resumes after the server has checked the prompt against policy and answered. Enterprise organizations get this sequence by turning on inference hooks. One exception matters: a server that fails or answers too late leaves the outcome to the "Failure handling" setting, which by default lets the request proceed unchecked.